`fto-triage`, the freedom-to-operate triage skill in Anthropic's ip-legal plugin, treats claim construction (deciding what a claim term means) as the attorney's job. If a term could be construed narrowly or broadly and the choice changes the infringement read, Claude is told to flag the term and note both constructions, never picking one silently. Indirect infringement, whether induced or contributory, and divided infringement are flags only: Claude notes that they may apply and require patent counsel, without attempting a full analysis.